An incident-response firm wants an assistant that helps its analysts work through intrusion alerts for clients. The developer has built on Claude Fable 5 before and asks whether Anthropic has a model meant for defensive security work, and what it would do to the budget.

That model is Claude Mythos 5, offered separately from Claude Fable 5 for defensive cybersecurity workflows. Its specifications and pricing are identical to Claude Fable 5's, so the firm's estimates carry over: a 1M-token context window, 128K max output tokens, $10 per million input tokens and $50 per million output tokens.

Access is the difference. Only organizations verified through one of Anthropic's verification programs, such as the Cyber Verification Program, can use Claude Mythos 5, so the firm has to be verified before the developer can call it.